Company and market research, deal diligence, and deep analysis can involve thousands of documents and sources. To handle that many at once, one Claude-powered financial services platform extracts from them, analyzes them, and runs multi-step agents across them, then returns a clear answer with sources. On the Claude Marketplace this capability is called "Research, diligence, and analysis", and it belongs to Hebbia.